An infrastructure engineer for a video game studio's dialogue tool is consolidating cloud storage. On the list is pointing a Claude workspace at a new bucket and removing the old one this week, while two investigations requested by Anthropic are still unresolved.

The order matters in Enterprise Frontier Safeguards (beta) on Claude Platform. Those investigations are Safety Cases, and the team answers each by writing a response file to the Case bucket, where Safety Case and Transcript files are stored. If the workspace's Case bucket or safety data bucket is changed or removed first, Anthropic might not read that response file.

The migration should run in this sequence:

1. Respond to every open Safety Case for the workspace.
2. Wait until each closes, shown by `status.type` set to `closed` in its Safety Case file.
3. Change or remove the bucket.